"It's asking me for a spending limit. Did we configure something wrong?" writes a colleague who is testing the pay-with-your-own-account flow of an unreleased carpentry quote generator.

Nothing is misconfigured. With Linked billing, in beta as part of Claude Platform OAuth, an app that isn't live yet adds a requirement on the approval page at `auth.claude.com`: besides signing in to Claude if needed, selecting the organization to link and approving, the person who approves must set a spend cap for the app.

The colleague should enter a cap and continue. Two other conditions apply to this trial. Until the app is live, only people on its **Test users** list can link it. The test user also needs the Admin or Billing role in the test customer, which is a second Claude organization of your own that pays Anthropic directly.